The feature called fallback credit, in beta on Claude Platform, handles the cost of switching models after a refusal. A developer whose request has been refused can send it again to a different model, known as the fallback model, without paying to cache the conversation a second time. The mechanism is a credit token. It arrives with the refusal, provided the refused request included the beta header `fallback-credit-2026-07-01`, and the retry redeems it.